**`content_block_location` example, field by field**

`content_block_location` marks a Claude API citation into a custom content document, one whose text blocks the developer supplied.

```json
{
  "type": "content_block_location",
  "cited_text": "These are important findings.",
  "document_index": 2,
  "document_title": "Custom Content Document",
  "start_block_index": 0,
  "end_block_index": 1
}
```

`document_index` 2 means the third document in the request. The range 0 to 1 covers one block, the first, since `start_block_index` is 0-indexed and `end_block_index` is exclusive.